**Where does Claude actually show up in VS Code?**

*I'm about to install the Claude Code extension. Will I be switching to some separate app to talk to Claude, or does it live inside the editor?*

It lives inside the editor. The Claude Code extension for VS Code adds a chat panel, and that panel sits next to the files you're working on, so the conversation and your open file are side by side. To bring it up, open any file and click the Claude icon, an orange starburst at the top right of the editor. You type in the prompt box at the bottom of the panel. The extension needs VS Code 1.94.0 or later.